Colleagues who browse or search the Team tab in Claude's Projects section can discover a project and start a chat with it when that project is public. They still cannot read the chats that another member has held in it, because those remain private until their owner shares them manually. This behavior applies to public projects on Team and Enterprise plans, in organizations where public projects are enabled.